# How the Claude Agent SDK asks a user for input

An agent built on the Claude Agent SDK can reach a point in its task where a person has to decide something. Claude may need permission to delete files, or it may need to know which database a new project should use. The application presents that request to the user and sends the decision back. The mechanism is a callback passed in the query options, named `canUseTool` in TypeScript and `can_use_tool` on `ClaudeAgentOptions` in Python.

For tool approvals, the callback fires when Claude wants a tool that no earlier step of the permission flow has approved. Some configurations skip it. In `dontAsk` mode, for example, Claude Code does not call it.

Each invocation carries three arguments. The first, `toolName`, names the tool, such as `"Bash"`, `"Write"` or `"Edit"`. The second, `input`, holds the parameters Claude is passing, and its contents depend on the tool. The third is called `options` in TypeScript and `context` in Python, where its type is `ToolPermissionContext`. It holds optional `suggestions`, which are proposed `PermissionUpdate` entries that avoid prompting again, and a cancellation signal. That signal is an `AbortSignal` in TypeScript, while Python reserves the field for future use.

Several kinds of request arrive through this one callback, and the tool name separates them. For example:

- An ordinary tool name such as `"Bash"` or `"Write"` marks a call that the permission flow has neither approved nor denied yet.
- `"AskUserQuestion"` means Claude has a question for the user.
- `"SandboxNetworkAccess"` means a sandboxed command needs the network, and the `host` field of the input argument says which host it needs.